Tomás tests third-party MCP servers from a cloud virtual machine. He knows that a server chooses the URLs a client visits during OAuth sign-in, and he worries that a malicious one could aim those requests at the machine's metadata service. He has started drafting firewall rules.

MCP Inspector v2 already sends this traffic through a destination guard. Every Node client and the web backend use it for OAuth discovery, registration, token exchange and revocation. The guard permits only `http` and `https`, and it refuses these link-local and metadata addresses:

* `169.254.0.0/16`
* `100.100.100.200` and `192.0.0.192`
* their IPv4-mapped and NAT64 IPv6 forms
* `fe80::/10` and `fd00:ec2::254`

Loopback, private (RFC 1918) and CGNAT addresses stay reachable, since local and LAN servers are legitimate targets. Tomás should note two gaps: the guard never covers the MCP endpoint he configured, and behind `HTTPS_PROXY` blocking metadata addresses is the proxy's job.